Before writing Claude Platform resources as code, check that the installed Terraform version is at least 1.11 and that the `ant` CLI is available. Anyone planning to define Managed Agents resources should also confirm that their organization has access to Claude Managed Agents. Those three items make up the requirements of the Anthropic Terraform provider, which is in beta.